**Longer answers that are no better**

An accountant asks Claude Cowork to check one formula in a spreadsheet. He gets several pages back, with suggestions for reorganizing tabs he never mentioned. On another occasion Claude reached the correct figure, kept re-checking and ended on a different one.

These are signs that the effort setting is too high for the task. Effort, available in Claude Chat and Cowork, controls how thoroughly Claude works on its own before replying. With too much of it, responses can grow more verbose with no gain in quality, the scope can spread beyond the request, and Claude may arrive at a correct answer, continue verifying and talk itself out of it.

The remedy is to turn effort down and see whether those problems disappear. Lower effort also spends less of his usage limit on each task.